The Corporate Counsel Plugin (`corporate-legal`) in Anthropic's claude-for-legal repository ships with three integrations. Slack lets it search messages, read channels and find discussions. Google Drive lets it search, read and fetch documents. Box covers data room and document management. These integrations need MCP servers configured in the user's environment, which are not bundled with the plugin; without them, the plugin falls back to file output.